Limiting where a Claude Code session can be moved with the `/cd` command calls for a permission rule aimed at the person typing rather than at Claude. Claude cannot invoke the thing these rules name, because it isn't a tool the model can call, and they are checked only when the user runs `/cd`. The rule type for this purpose is `Cd`.